Before a team commits an Apple-platform app to `LanguageModelSession`, it can compare its needs against six known gaps. Beta headers, token counting, the Files API, batch processing, stop sequences and controls over prompt caching all lack a representation in Apple's Foundation Models provider protocol. None of them can be used through Claude for Foundation Models, the beta Swift package that plugs Claude into that framework. Caching itself still happens, applied by the package without settings. Anthropic's client SDKs give direct Messages API access in other languages.